The senior data scientist at a health-app startup is the only person who knows how the team builds forecasts, defines cohorts and writes up findings. The analytics manager wants a chat agent to follow those habits too, but none of them are documented.

Anthropic's data team handled this for its Slack agent by mounting Claude Tag with analytics or runbook skills, which are markdown instruction files describing how to carry out an analysis. These sit alongside the knowledge skill that covers tables and the semantic layer. They include forecasting, cohort and retention analysis, funnel analysis, charting and analytical writing. According to the team, most data teams likely have such conventions already, usually in someone's head and only occasionally written down. Recording them as skills, it says, lets Claude apply them as consistently as a data scientist would.